# Pull request: prompt and tool changes for the trip-planning assistant

**Model:** Claude Sonnet 5.5 on the Claude API

**Why**

Reviewers found answers about baggage fees and entry requirements given with no search call. On chat and knowledge-work tasks, Claude Sonnet 5.5 sometimes answers from its training knowledge even when a web search would reveal that what is allowed, required, or charged has changed. That matters most for research and support products like ours, whose answers depend on current details. Users also saw little while itineraries were being assembled.

**Removed from the system prompt**

```text
Minimize tool calls.
Hold all findings for the final response.
```

Wording that discourages tools is the first thing to take out when the model skips searching, and "only use tools when strictly necessary" would belong on the same list. The second line suppresses progress updates, so it must go before we ask for any.

**Added to the system prompt**

The assistant already has a search tool, so it gets this instruction:

```text
Use the search tool to check specifics that may have changed since your training, such as what is allowed, required, or charged, even when you feel confident. For researched work such as a report or a comparison, gather current sources rather than writing from your training knowledge.
```

We also request a line on what the model is about to do ahead of its first tool call, and a short recap when it finishes. Claude Sonnet 5.5 follows requests for updates at set points.

**New tool**

A tool for sending the user a message now covers exact text in the middle of a long turn, such as a question about travel dates that needs an answer. The prompt limits it to that kind of content. It is declared in the first request of each session, so the `tools` list never changes later.